**Q: Were big enterprises the most enthusiastic group about AI agents in the 2026 State of AI Agents Report?**

Not on the "very optimistic" measure. When the 2026 State of AI Agents Report asked director+ decision makers using only off-the-shelf AI agents how optimistic they were about the role agents would play at their organization in 2026, startups and small and mid-sized businesses (SMBs) led, with 78% very optimistic. Enterprises followed at 64%, and mid-market respondents trailed at 38%. The "somewhat optimistic" shares ran in the opposite order: 22% of startups and SMBs, 36% of enterprises and 53% of mid-market respondents. The report still describes enterprises as showing especially strong confidence in the technology's potential.